The memory tool is a generally available, client-side tool on the Claude developer platform. Claude asks to `view` and `create` files under `/memories`, and the developer's code decides where those files land. The Building blocks program `06_memory.py` in `anthropics/cwc-workshops` runs two sessions: session 1 is a debrief, and session 2 is a brand-new conversation, set a week later, that reads what session 1 wrote. The files end up in `./sutro_memories/`, and the API keeps none of it.